"Commitments on Model Deprecation and Preservation" (anthropic.com/research/deprecation-commitments) details how Anthropic mitigates the impact of retiring Claude models, through long-term preservation of model weights and other measures. Anthropic names three downsides of retirement. Users who value specific models must migrate to new versions, researchers lose access to models for ongoing and comparative studies, and retirement introduces safety- and model welfare-related risks. Making past models publicly available again is something Anthropic hopes to do at some point.